An inventory agent for a bicycle shop calls tools to check stock and logs Claude's reasoning summary at each step. Its validator rejects any thinking block without text and removes it from the history. Now and then a response that completed without any error or cutoff trips the validator, and the tool loop loses a block it needed.

A normal finish doesn't guarantee a summary. Even with `display: "summarized"`, the Claude API can return a `thinking` block whose `thinking` field is an empty string, so code should always tolerate that. What matters is `signature`, the field holding the full thinking in encrypted form, which the API uses to restore the reasoning later. A signed block is valid and goes back as usual: add the response's `content` to `messages` unchanged as one assistant message. When returning tool results, every thinking block of the turn in progress is required.